# Deciding where a Claude Code setting belongs

Claude Code settings can be saved in three places, and Anthropic publishes an example file for each. The examples are plausible files that show the shape and offer parts to copy. None of them is a recommended baseline, so keep only the keys you want and change the values.

| Who the setting is for | File |
|---|---|
| One developer | `~/.claude/settings.json` |
| A team sharing a repository | `.claude/settings.json`, committed |
| An organization | `managed-settings.json` |

**Is it a personal preference that should follow you everywhere?** Put it in `~/.claude/settings.json`. That file applies to every project you open, and any key you leave out keeps its default.

**Should everyone who clones the repository get it?** Save it in `.claude/settings.json` at the top of the repository and commit the file. Teammates then receive the same permissions, hooks, and plugin marketplace.

**Does it need to reach cloud sessions?** The committed team file is read by cloud sessions outside a project's threads. A cloud session with one repository starts inside the clone, so the repository's `.claude/settings.json` applies there as well.

**Is it telemetry configuration?** The repository is the wrong place for it. Claude Code ignores the OpenTelemetry exporter variables when they appear in a repository's settings files, apart from some values that turn telemetry off. An organization sets those variables in managed settings. Otherwise, each person sets them in their own `~/.claude/settings.json`.